**How should my test harness handle `storage_not_ready`: fail the run or retry?**

Retry. On Claude Platform, a Messages API request to a workspace that uses Enterprise Frontier Safeguards (EFS, in beta) customer-owned storage can return a 503 error with the code `storage_not_ready`. The right response is to try again in a minute, so have the harness pause that long before resending. Two other rules apply to the requests that confirm your bucket works. They must use a credential for the workspace you attached to the bucket, and they must carry no sensitive data. After they succeed, list the bucket's `slab/` folder to confirm that Sealed Safety Data arrives.